Priya, an application security engineer, keeps a spreadsheet listing where outside data gets into each program she reviews, but every row is shaped differently and nobody else can use it. A consistent layout appears in "The vulnerability detection agent", a Claude Cookbook recipe published April 22, 2026. It uses the Python Claude Agent SDK with `claude-opus-4-7`, and a multi-turn `ClaudeSDKClient` session writes a threat model to `THREAT_MODEL.md`. In the refined sample output, the "Entry points & trust boundaries" table has four columns:

```
| entry_point | description | trust_boundary | reachable_assets |
```

Each row names a way in, describes it, states where untrusted input crosses into the program (such as "untrusted file → stack"), and lists what an attacker could reach from there. Priya needs authorization to assess any real code she points the agent at.